`/regulatory-legal:reg-feed-watcher` is a command in the regulatory-legal plugin of Anthropic's Claude for Legal repository. Running it checks regulatory feeds right away and reports what is new. Its scheduled counterpart is reg-change-monitor, which is an agent rather than a slash command. That agent performs a regulatory feed sweep on a schedule and applies a materiality filter to it. Output from either one is a draft for attorney review and is not legal advice.